**Q: My `keybindings.json` works in Claude Code chat, but I've always assumed agent view's shortcuts are hardcoded. Can I change `Ctrl+S`, `Ctrl+T` or `Ctrl+G` there?**

They were fixed before v2.1.257, when agent view (`claude agents`) ignored `keybindings.json`. Claude Code v2.1.257 made those three keys follow your file:

| Key | Context | Action or binding |
| - | - | - |
| `Ctrl+S` | `Agents` | `agents:switchView` |
| `Ctrl+T` | `Agents` | `agents:togglePin` |
| `Ctrl+G` | `Chat` | `chat:externalEditor` |

`Ctrl+G` is the odd one out: it goes through the `Chat` context's `chat:externalEditor` binding, while the other two use actions in the `Agents` context. Agent view is in research preview, so its interface and keyboard shortcuts may change.